**Q: Our code uses `AnthropicBedrock` to call Claude. I always took `AnthropicBedrockMantle` to be another name for the same class. Is it?**

They are distinct SDK clients. `AnthropicBedrock` belongs to the legacy Amazon Bedrock integration for Claude, the one identified as `bedrock-runtime`. `AnthropicBedrockMantle` is the client for Claude in Amazon Bedrock.

Since your code uses `AnthropicBedrock`, you are on the legacy integration. It offers both global endpoints and regional endpoints, and some features are not supported on it. Before you build on a Claude API feature, check it against the list of unsupported features for `bedrock-runtime`, and take your model IDs from that integration's own list.